**Context editing's data handling terms: what kind of API call do they cover?**

They cover calls to `/v1/messages` that include `context_management` in the request. That combination of endpoint and parameter is how you use context editing on Claude Platform, the beta feature that clears earlier tool results or thinking blocks from the history before Claude receives the prompt.

For such a request, the terms are these. Zero data retention (ZDR) is eligible, although restrictions apply to Covered Models. HIPAA is not eligible. To find the affected calls in a codebase, look for Messages API requests that set `context_management`; they must also send the beta header `context-management-2025-06-27`.